**Support thread: "I told the agent to stop, and the crawl kept going"**

> We use async tools in Claude Managed Agents. Our agent had two scripts open on the primary thread, a site crawl and a summary job. I sent a `user.message` saying "stop the crawl". The API accepted it, but the crawl continued. Is that a bug?

No. In Claude Managed Agents (beta), a session with async tools takes a `user.message` while scripts and tool calls are open, even at `requires_action`, apart from a few cases where the API still rejects one. Acceptance doesn't mean immediate action. The agent can respond before its scripts end or read the message later, and its reply might not come until a script gives output.

The message itself leaves scripts running and calls open, except after some stops. It also neither allows nor denies a call. What you sent was a request. The agent can list the primary thread's open scripts and end one, and the server then closes that script's open calls. The agent might not do it, though.

You have two other tools:

- **End the single call.** If the crawl runs through a custom tool that your code answers, stop the work on your side and send a `user.custom_tool_result` with `is_error` set to `true`. The crawl script gets the error and the summary job continues. The agent might call the tool again, so make a repeat safe. Deny the call instead if it still waits for your confirmation.
- **Interrupt.** When the script must end, send `user.interrupt`. It ends every open script of the threads it reaches and closes their open calls, so an interrupt that reaches the primary thread ends your summary job too.